**Comparison: batches, technologies and modalities in the scvi-tools skill**

Single-cell datasets can differ by batch, by technology or by the kind of measurement they hold. The scvi-tools skill in Anthropic's bio-research plugin gives separate guidance for each.

Batch information is supplied as an argument. For integration, the skill says to specify `batch_key` while setting up the AnnData object, `adata`, alongside the layer that holds raw counts:

```python
scvi.model.SCVI.setup_anndata(adata, layer="counts", batch_key="batch")
```

Strong batch effects across technologies are handled by a choice of model, since the skill's decision tree recommends sysVI for them. The type of measurement, or the analysis wanted, decides the other models in this table.

| Situation | Model | Reference file |
|---|---|---|
| Strong cross-technology batch effects | sysVI | `references/batch_correction_sysvi.md` |
| RNA + protein (CITE-seq) | totalVI | `references/citeseq_totalvi.md` |
| RNA + ATAC (multiome) | MultiVI | `references/multiome_multivi.md` |
| scATAC-seq only | PeakVI | `references/atac_peakvi.md` |
| RNA velocity | veloVI | `references/rna_velocity_velovi.md` |

totalVI and MultiVI both pair RNA with a second modality, protein for the first and ATAC for the second. MultiVI and PeakVI both involve ATAC data, and the presence of RNA separates them. veloVI sits on its own branch of the tree, reached when RNA velocity is needed.

Outside its own files, the skill points readers to the scverse/scvi-tools issues on GitHub, the Model Hub at huggingface.co/scvi-tools on Hugging Face, and the documentation and tutorials at docs.scvi-tools.org.